Claude Opus 5.6, Claude Opus 5.5, Claude Opus 5, Claude Opus 4.8, Claude Opus 4.7, Claude Opus 4.6 and Claude Opus 4.5 work with Enterprise Frontier Safeguards (EFS) for customer traffic on the Claude API and Claude Models on Google Cloud (Anthropic managed). EFS for customer traffic is the beta feature that a company uses to offer EFS to customers it serves with Claude. These seven Opus models are supported through the Messages API.